FMP, a financial data plugin for Claude, supports a set of research tasks named on its marketplace listing. Users can look up a company's fundamentals and pull its financial statements. They can screen stocks, read earnings transcripts, and track trades made by insiders and by members of Congress. The listing notes that the plugin does more than these tasks.